**Q: Can I simplify the container startup in riv2025-long-horizon-coding-agent-demo to plain `python bedrock_entrypoint.py`? The prefix looks optional.**

Doing so would cost you your logs. The CMD in the Dockerfile of this archived demo first copies the prompts and the scaffold template (a pre-configured React and Vite starter project) to the workspace, and then runs:

```
opentelemetry-instrument python bedrock_entrypoint.py
```

The repository's onboarding guide calls the `opentelemetry-instrument` wrapper critical. Without it, AWS Distro for OpenTelemetry (ADOT) does not capture the output of Python's `logging` module, and no CloudWatch logs appear.